**Q: So I cut a few slides from a deck I built in Claude Desktop on third-party (3P) and saved it. Is the old content gone from my disk, or does the app hang on to earlier saves?**

The old content can still be there. Designs and slide decks, along with the comments on them, are stored in `typed-artifacts/` in the application-data directory (the `Claude-3p` folder). The app keeps the files of up to 20 of the newest saves of each design or deck, so the slides you removed can remain in an earlier save.

The same folder holds the design systems that users added on the computer. In Claude Desktop 20.10192.0 or later, it also keeps up to 20 of the newest saves of each design system.